**No switch for concurrent actions in one browser or desktop**

Developers hoping to speed up an agent by running several `navigate` calls at once on the same toolset won't find an option for it. The second call waits until the first is done. This one-at-a-time execution applies to calls on a single toolset, browser or computer, and it can't be disabled. It's a limitation of Claude's beta SDK toolsets for Python and TypeScript.